**Q: Does the On-Call Kit give us a constantly refreshing status report out of the box?**

Not by default. Anthropic's On-Call Kit defaults to status on demand: you ask in the channel and get an answer grounded in the open incident records. A standing report is opt-in through the optional `weather` skill and routine, which compiles open incidents, build health, merge-queue stats and deploy lag onto one page.

Even then it is not a fast-polling agent. Each cycle opens with a quick check of whether a report is due, frequently while a page-severity incident is open and hourly when things are quiet, and it exits if the time hasn't come. An agent that re-investigates and posts on every cycle is explicitly out of scope. The full design is in `skills/weather/SKILL.md`.